Priya, a technical writer at a tooling company, is preparing an internal briefing on who runs the Model Context Protocol (MCP). She found a proposal describing the project's roles and plans to quote it as today's rulebook.

The document is SEP-932, titled "Model Context Protocol Governance." SEP stands for Specification Enhancement Proposal, and this one is of type Process. David Soria Parra authored it, it was created on 2025-07-08, its sponsor is listed as None, and its pull request is #931.

Its status is Final, and it is preserved as a historical record of the design as accepted. Changes made to the protocol after finalization do not appear in it. Priya can cite SEP-932 for what was accepted, with its date attached, but for authoritative requirements she should consult the current MCP specification and its changelog.